**Receiving a session thread's events as a stream in the Claude API beta**

When a program wants a thread's events streamed instead of listed, the Claude API beta provides a GET path where `/stream` follows the thread identifier directly.

```
GET /anthropic/v1/sessions/{session_id}/threads/{thread_id}/stream
```

A handler for that stream needs a case for `agent.tool_result` and another for `user.tool_result`, because a built-in tool call can return its result as either event. The beta reference calls the endpoint Stream Session Thread Events.